We pay as we go on the Claude Platform and have no commitment with Anthropic. I assume we can still use linked billing for a partner's product?

That's correct. Linked billing, Anthropic's beta option for paying for the Claude usage inside a partner's product, accepts either an existing Anthropic commitment or pay as you go. The usage is billed to your Claude Platform organization under the billing terms you already have. One caveat concerns credits: some promotional credits can't be used for this usage. Your organization must also be billed directly by Anthropic, and the partner's product has to support linked billing.